**Q: My understanding is that once we hook Box up to Claude Desktop, the files and login tokens get relayed through Anthropic's servers. We're on third-party inference. Is that right?**

No. With the Box connector in Claude Desktop on third-party inference, the device talks to Box directly through Box's remote MCP server at `https://mcp.box.com`. Neither Box data nor Box tokens pass through Anthropic's infrastructure.

That does not mean the content stays on the device. Whatever Claude reads from Box becomes part of the conversation, and the conversation goes to your organization's inference provider. If a user asks Claude to summarize a document stored in Box, the text that Claude reads from it reaches that provider along with the rest of the conversation.